Thinking blocks in Claude Opus 5.6 responses all need to go back to the Messages API in their original positions when the conversation continues. The rule includes empty blocks, and `thinking` blocks are empty by default on Claude Opus 5.6. It also includes progress updates, which are the `thinking` blocks that hold text between tool calls. Edited, reordered, or partly dropped thinking blocks return a 400 error.